The `Anthropic` client constructor in the Anthropic Python SDK accepts `base_url` and `http_client` together, so one client can target a custom server and reach it through a proxy. In the pattern below, `base_url` names the server that receives Claude API requests, and `DefaultHttpxClient`, imported from `anthropic`, takes the proxy address in its `proxy` argument.

```python
from anthropic import Anthropic, DefaultHttpxClient

client = Anthropic(
    base_url="http://my.test.server.example.com:8083",
    http_client=DefaultHttpxClient(proxy="http://my.test.proxy.example.com"),
)
```